A marketplace for pottery classes usually greets new members with a studio tour video, a profile photo upload, and a preferences form. Its developer wonders how much of this fits when someone joins while adding the marketplace's connector in Claude.

Signing up with Claude, a Beta Service whose behavior can change, allows sign-up steps for a new account. They come after the person is signed in and before the permission screen, and they appear in the same browser session. They should be short, because Claude's request, the one asking the authorization server for access to the account, lasts 30 minutes. The server completes that request only if it was saved less than 30 minutes earlier. Trimming the welcome sequence to the essentials leaves the person time to approve access.